**How to build the backend for a Zoom Meeting SDK join**

These steps follow the Pattern 3 example (REST API plus Meeting SDK events) in the guide "Retrieve Meeting Details and Subscribe to Events", part of the partner-built Zoom plugin in anthropics/knowledge-work-plugins. The backend looks up the meeting, signs a credential and hands both results to the browser.

**1. Fetch the meeting.** Send a GET request to the Zoom REST API with an access token in an `Authorization: Bearer` header. Keep four fields of the response: `id`, `password`, `topic` and `join_url`. In the code below, `getAccessToken()` is the guide's helper that returns an OAuth access token.

```javascript
async function getMeetingDetails(meetingId) {
  const token = await getAccessToken();

  const response = await axios.get(
    `https://api.zoom.us/v2/meetings/${meetingId}`,
    { headers: { 'Authorization': `Bearer ${token}` } }
  );

  return {
    id: response.data.id,
    password: response.data.password,
    topic: response.data.topic,
    join_url: response.data.join_url
  };
}
```

**2. Sign the SDK signature.** The signature is a JWT (JSON Web Token) with the header `{ alg: 'HS256', typ: 'JWT' }`. The example's function `generateSignature(meetingNumber, role)` builds it on the server with `jsrsasign`, using `ZOOM_SDK_SECRET` as the secret. Its final statement signs the header and payload objects:

```javascript
return KJUR.jws.JWS.sign(
  'HS256',
  JSON.stringify(header),
  JSON.stringify(payload),
  process.env.ZOOM_SDK_SECRET
);
```

**3. Expose one endpoint.** The route `GET /api/meetings/:meetingId/join` reads an optional `role` query parameter that defaults to 0, runs the two earlier steps and returns five values to the frontend: `meetingNumber`, `password`, `signature`, `sdkKey` and `topic`.

```javascript
const { meetingId } = req.params;
const { role = 0 } = req.query;

const meeting = await getMeetingDetails(meetingId);
const signature = generateSignature(meeting.id, role);

res.json({
  meetingNumber: meeting.id,
  password: meeting.password,
  signature: signature,
  sdkKey: process.env.ZOOM_SDK_KEY,
  topic: meeting.topic
});
```

The response carries the SDK key but not the SDK secret, and it omits the `join_url` retrieved in step 1.